**Namespaces of received event types in Claude Managed Agents**

Event types that a client receives from a Claude Managed Agents session are written in dot notation, and the part before the dot is a namespace. `agent.*` events cover what the agent produces and does with tools, such as `agent.message` and `agent.tool_use`. `session.*` events cover session and thread state, updates, usage and errors, such as `session.status_idle` and `session.error`. `span.*` events track model requests and outcome evaluation, for example `span.model_request_start`. `workflow_run.*` events follow workflow runs, for example `workflow_run.created`.